**`telemetry.forward_to` with an in-cluster collector**

`telemetry.forward_to` in the Claude apps gateway's `gateway.yaml` requires `https://` URLs, apart from a collector on the gateway's own loopback interface. That leaves two ways to use a collector running in the same cluster. One is to expose it over HTTPS at its own internal address and list that address. The other is to run it as a sidecar next to the gateway and set `CLAUDE_GATEWAY_ALLOW_LOOPBACK=1` in the gateway's environment, which permits exports to loopback.